Between 2019 and 2022, the security industry formalized insider risk as its own discipline, separate from perimeter defense, on the recognition that compromising a person who holds legitimate access is often the most dangerous external attack vector. That history is applied to AI agents in "Zero risk isn't the job: a CISO's guide to agentic AI," where Anthropic Deputy CISO Jason Clinton contends that an agent drifting from its operator's intent cannot be told apart from an insider attack.